`valid`, `invalid` and `unknown` are the three values of the top-level `status` that `mcp_oauth_validate` returns. That call, part of the Claude Managed Agents beta, checks an `mcp_oauth` vault credential after a refresh failure.

| `status` | Meaning | Action |
| --- | --- | --- |
| `valid` | The token works. | None is needed. |
| `invalid` | The grant is gone, or the OAuth server rejected the refresh with a 4xx. | Prompt the end user to re-authorize. |
| `unknown` | A transient error occurred (5xx, 429 or network failure). | Wait and retry. |